**I've already signed in with `ant auth login`. Will the knowledge-wiki notebook pick that up without my passing a key to the client?**

Yes, as long as your `ant` CLI is version 2.0 or later. The knowledge-wiki quickstart in anthropics/claude-quickstarts follows the standard Anthropic credential chain. You construct the client with no credential arguments, and it uses whichever option applies to you. The three options are an `ANTHROPIC_API_KEY` set in the environment or in a `.env` file in the quickstart's folder, an `ant auth login` profile, or Workload Identity Federation.